**Q: I thought it would be nice for our risk detection emails to use a friendly name, so I entered the address as `Agent Alerts <alerts@example.com>`. Now our self-hosted Managed Agents server logs `must be one plain email address`. Isn't that a normal address format?**

The display name is the problem. In the mail settings of a self-hosted Claude Managed Agents server, the address has to be written in the bare `local@domain` form, with no name attached. For your example, that means:

```text
alerts@example.com
```

Drop `Agent Alerts` and the angle brackets, then restart the server. The `check-mail` command shows mail settings errors as well as the server log, so you can look for `must be one plain email address` in either place.